A scored mechanism is whatever an eval score depends on: a memory store that a Claude agent writes to, a tool it should call, or a file it should read. `/claude-api hillclimb`, the workflow for iterating on a fixed eval, trusts no score until a one-off probe shows that mechanism taking effect end-to-end. If results look as though the mechanism does nothing, the wiring gets inspected before anyone concludes that the model is incapable of the task.